Kwame is a freelance bookkeeper who also helps relatives with their businesses. His sister wants her online clothing shop refreshed, his cousin needs a single page to promote a new cleaning service, and he would like a site resembling one he found for an accounting firm. He wonders whether these are three different tools or one.

The website-redesign component of the Website Redesign & Landing Page Design plugin, listed in the Claude marketplace, covers all three. Its description names a new version of someone's homepage or online shop, a landing page for a business, and a website like one the user links. His sister's shop fits the first case, his cousin's page the second, and his own site the third, using the accounting firm's link.